**No special stop reason for waiting**

Code that already handles tool calls on the Claude Messages API will see a request to wait in a familiar form. The response stops with `stop_reason` `tool_use`, as it does for other tools that the application runs, and contains a block like this:

```json
{ "type": "tool_use", "id": "toolu_02", "name": "wait", "input": { "timeout_seconds": 120 } }
```

The `120` is Claude's limit for this one wait. It may be absent, and the API doesn't act on it. This is a call to the wait tool of async tools.